# Worked Example: A Year-End Campaign in Claude Cowork, in Order

This walkthrough traces the year-end campaign example from Claude Academy's nonprofit marketing tutorial. The user is an operations lead at a nonprofit, the product is Claude Cowork, and the order of events matters at several points.

**At the start.** The operations lead can give the campaign five hours a week. The plan that Claude builds for her fits within those hours.

**Before any draft exists.** The campaign's appeal, the message that asks people to donate, tells a story involving a parent. Claude checks whether that parent agreed to share the story, and this check comes ahead of the writing.

**At the drafting stage.** With the check on the parent's agreement done, Claude drafts the appeal. The draft is written in the voice of the organization.

**Between the draft and the send.** One impact number, a figure describing the organization's effect, turns out to be a problem. Claude tells the operations lead that it can't find a source for that number, and she hears this before the appeal goes out.

**After the campaign.** The results are now in, and they become the material for the last piece of work. From Claude Cowork the operations lead gets a short board deck, a brief presentation for the organization's board, built from what the campaign produced.